A developer who wants to know what Claude API usage costs at present should consult Anthropic's pricing page, which carries the latest prices. Someone estimating the cost of a project built on the Claude API, for example, would take the numbers from there. The Claude Help Center gave this same direction on March 16, 2026, when it answered the question of how to learn more about Claude API pricing by pointing to the pricing page.